During a Claude Code session on Windows, a build engineer named Okoro has an ask rule for one exact PowerShell command, meaning he expects a prompt before it runs. His team also has a broader deny rule that happens to cover that command. No prompt appears, and the command is refused.

This follows a change in Claude Code 2.1.319. A session's exact Bash or PowerShell ask rule is now refused, not asked about, when a broader deny rule covers the command. The narrower ask rule does not give Okoro a prompt to approve.

His colleague on Linux notices a new prompt from the same release. The Bash tool now asks for permission before running `which` with flags outside a lookup/display set, so a `which` call with such flags waits for her approval.